**I'm new to this and just want to check an organization invite from my terminal. What command do I run against the Claude API, and where does my key go?**

A single curl command does it, using the Get Invite endpoint:

```bash
curl https://api.anthropic.com/v1/organizations/invites/$INVITE_ID \
    -H 'anthropic-version: 2026-10-21' \
    -H "Authorization: Bearer $ANTHROPIC_API_KEY"
```

Your key goes in the `Authorization` header as a bearer token, which is the word `Bearer` followed by a space and the key. Before running the command, set the shell variable `ANTHROPIC_API_KEY` to your key and `INVITE_ID` to the ID of the invite you want. The `anthropic-version` header shown here is optional on this endpoint. The call returns an `OrganizationInvite` object.